A developer named Tomasz has been asked by his company's growth lead to get Claude set up for writing campaign briefs and newsletters. He has a terminal open and wants the exact steps.

What he needs is Anthropic's Marketing plugin, which lives in the GitHub repository anthropics/knowledge-work-plugins. Installation takes two commands, run in this order:

```bash
claude plugin marketplace add anthropics/knowledge-work-plugins
claude plugin install marketing@knowledge-work-plugins
```

The first command adds the repository as a plugin marketplace. The second installs the plugin named `marketing` from it, written as `marketing@knowledge-work-plugins`. The two identifiers differ slightly: the marketplace command uses the full repository path with the `anthropics/` prefix, while the install command uses only `knowledge-work-plugins` after the `@` sign. The plugin is primarily designed for Cowork, Anthropic's agentic desktop application, and also works in Claude Code.